`tool_runner`, reached through `anthropic.beta.messages` in the Anthropic Ruby SDK, handles the tool execution loop of a Claude API conversation automatically. It sits in the `beta` namespace and takes `model`, `max_tokens`, `messages` and `tools`. Chaining `each_message` passes each message to a block. Below, `Calculator` is your own subclass of `Anthropic::BaseTool`, and `tools` receives an instance of it.

```ruby
anthropic = Anthropic::Client.new

anthropic.beta.messages.tool_runner(
  model: Anthropic::Model::CLAUDE_OPUS_5_6,
  max_tokens: 1024,
  messages: [{role: "user", content: "What's 15 * 7?"}],
  tools: [Calculator.new]
).each_message { |message| puts message.content }
```